Felix, an IT generalist at an architecture firm, put the office proxy address into the Claude Code policy in the claude.ai console. Machines had cached it, yet after a restart behind the proxy the policy wouldn't refresh.

Claude Code withholds several categories of variables in the cached `env` block of server-managed settings (Team and Enterprise plans) until the server confirms the payload. This stops a cached proxy, certificate authority, endpoint or credential value from redirecting, intercepting or re-authenticating the settings fetch itself. Examples include `HTTPS_PROXY`, `NODE_EXTRA_CA_CERTS`, `ANTHROPIC_BASE_URL` and `ANTHROPIC_API_KEY`.

The hardening covers only the server-fetched cache. Endpoint-managed settings deployed through MDM or `managed-settings.json` are unaffected. Felix should set `HTTPS_PROXY` in an endpoint-managed `env` block (v2.1.223 or later), the shell environment or user settings, even if `ALL_PROXY` already names the proxy.